**When a command with no arguments is covered**

You don't need a second Claude Code rule for plain `ls` next to `Bash(ls *)`, or for `npm run` next to `Bash(npm run *)`, since the argument-free form is already included. Yet `npm --help` is missed by `Bash(* --help *)`, which does match `npm --help x`. The difference is the number of wildcards: that rule has two. Matching the bare command is a property of the space-separated trailing `*` in a Bash permission rule, and only where no other `*` appears.